**Q: We use Microsoft Foundry for self-hosted Claude Managed Agents. I set `fast_supported` on `claude-opus-5-5` like I would for Bedrock, and now all my fast agents fail on every turn. What gives?**

That setting is the cause. With the `foundry` inference provider, putting `fast_supported` on the standard `claude-opus-5-5` model makes each turn fail for any agent that requests fast mode. Remove it from that model's entry.

Foundry handles the feature differently: fast mode is its own model. For Claude Opus 5.5 that model is `claude-opus-5-5-fast`, which you deploy in Foundry, add to your settings file, and assign to agents with `speed` left out. All requests sent to it run in fast mode, and each costs more than the standard price.